**Continuing browser research on the train**

A sales consultant on a Team plan researches a prospect with Claude beside his browser at the office. He used to email himself notes so he could continue from his phone.

On his plan, the Claude in Chrome side panel runs as a Claude Cowork session, so the email is unnecessary. Every side panel session is saved in his history and lives with his Claude account rather than the machine where it began. He can pick it up on the web, in Claude Desktop, or on Claude Mobile. Skills, plugins, and connectors behave as they do in Cowork on desktop, and a skill saved in the side panel runs from any surface.

The Cowork side panel applies to Max, Ultra, and Team plans, to Pro plans as the rollout arrives, and to Enterprise plans where an admin has enabled it.